**Forcing a lookup fails with a 400 error**

Shoppers ask a parcel-tracking assistant where their order is, and the developer wants the order-lookup function called every time. His OpenAI SDK code names that function in `tool_choice`, the field that controls whether the model must call a tool. Against the Claude model he picked, the request returns a 400 error.

This is a known limitation of the OpenAI SDK compatibility layer for the Claude API. On some models, a `tool_choice` that forces a tool call returns a 400 error. That applies to both forcing forms: the value `"required"` and a named function. Changing from one to the other does not help.

The value to use is `"auto"`. It does not force a call, so the assistant's code should be ready for a reply that contains no tool call.